The IP Counsel Plugin (`ip-legal`) in Anthropic's claude-for-legal repository has three safeguards, according to its README. First, citations are tagged by where they came from, so a user can tell which ones a research tool supplied and which still need checking. Second, privilege markers are applied conservatively, with the stated aim that nothing waives by accident. Third, consequential actions, which the README lists as filing, sending and executing, are gated behind explicit confirmation.